**How big is Claude's context window on Amazon Bedrock?**

*Asked by a developer working from older numbers:* As far as I remember, every Claude model on Bedrock tops out at 200k tokens. Does that still hold?

**Answer:** Only for some models. On Amazon Bedrock's `bedrock-runtime` endpoint, the size depends on the version:

| Models | Context window |
|---|---|
| Claude 4.6 and later models | 1M tokens |
| Claude Opus 4.5, Claude Opus 4.1, Claude Sonnet 4.5, Claude Haiku 4.5 | 200k tokens |

An app on Claude Sonnet 4.5 therefore has 200k tokens, and moving it to a Claude 4.6 or later model raises that to 1M. Bedrock separately limits each request payload to 20 MB, and that limit can be reached first.